**Console on a self-hosted Claude Managed Agents server: is logging in something I configure?**

Yes. The console on your server has sign-in, and you set it up. The guide "Use the console on your server" covers the setup: https://platform.claude.com/docs/en/managed-agents/self-hosted/console.

That console is also where you start an on-demand review if you use risk detection, the feature in which Claude reviews agent sessions for behavior such as data exfiltration, credential misuse, prompt injection, and sandbox escape. Checks run daily, and clicking **Run check** in the console starts one right away. Reviews are calls to Claude Haiku 5.5 through your inference provider, and checks are billed to your organization.